It is late, and Oscar, the technical cofounder of a two-person company, realizes he invited the wrong contractor to his Anthropic organization. The invitation has not been accepted. He has a terminal open and wants a single command, with no program to write.

A curl request to the Claude API's Delete Invite endpoint does it. This beta organization endpoint deletes a pending invite. Oscar sets `INVITE_ID` to the invite's ID and `ANTHROPIC_API_KEY` to his key, then runs:

```bash
curl https://api.anthropic.com/v1/organizations/invites/$INVITE_ID \
    -X DELETE \
    -H 'anthropic-version: 2026-10-21' \
    -H "Authorization: Bearer $ANTHROPIC_API_KEY"
```

The invite ID ends the URL, and `-X DELETE` selects the HTTP method. The optional `anthropic-version` header is sent as `2026-10-21`. Authentication travels in the `Authorization` header as the word `Bearer` followed by the key.